Picture an application's own lookup tool that runs on the client side and returns a product manual to Claude through the Claude API. Having that manual serve as something Claude could cite became supported on September 3, 2025. Anthropic described the launch as support for citable documents in client-side tool results, a part of handling tool calls.